# Troubleshooting Claude's Inline Visuals

An inline visual is a diagram, chart or interactive piece that Claude builds inside its chat reply. These entries cover common disappointments.

**The result is a static image, but sliders were wanted.**
Check the wording of the prompt. A plain description of the topic tends to get a static picture from Claude. Phrases like "let me adjust," "something I can play with," or the single word "interactive" push it toward sliders and controls. A request for an "interactive, dynamic visualization" of an orbit, for instance, yielded a mechanism the student could run.

**The visual spends its space on things already understood.**
Claude was probably not told what to skip. Add one line about what is already clear, and more of the visual goes to the confusing part. A student who writes that they know a planet speeds up near the sun, but not why, gets the "why" animated.

**The layout is cramped.**
Ask Claude to clean up the formatting. That usually fixes it on the next turn.

**The visual needs to be kept, and it is unclear how.**
Hover over the visual to see its options. Copy as image copies a picture that can be pasted into notes beside the concept. Save as Artifact keeps the interactive version, which is the right choice if the sliders will be reopened later or the visual should outlast the conversation.